The stable Claude Platform feature called turning off thinking, which has Claude answer a Messages API request with no up-front reasoning, runs on ten models. The Opus entries are Claude Opus 5, Opus 4.8, Opus 4.7, Opus 4.6 and `claude-opus-4-5-20251101`. The Sonnet entries are Claude Sonnet 5.5, Sonnet 5 and Sonnet 4.6. The Haiku entries are Claude Haiku 5.5 and `claude-haiku-4-5-20251001`. The feature is eligible for zero data retention (ZDR), with restrictions that apply to Covered Models.